**`Usage credits required for 1M context` in the Desktop app**

`Usage credits required for 1M context` is the Claude Code error for a request that needs the 1M-token window on a plan that includes it only through usage credits. In a session the Claude Desktop app runs, its hint names no commands. It points at the claude.ai usage settings page, or, on Team and Enterprise plans, says to turn on usage credits at claude.ai/admin-settings/usage or to ask your admin.